# Code review briefing for MCP app messaging

Reviewers of an MCP app built on `@modelcontextprotocol/ext-apps` can check the points below, each drawn from the `apps-sdk-messages.md` reference in the `build-mcp-app` skill of the `mcp-server-dev` plugin.

**Server: the handler signature.** A tool handler has the shape `async ({ query }, extra) => {...}`. Reject code that pulls `{ notify }` out of `extra`. That argument is a `RequestHandlerExtra`, and `sendNotification` is the route for progress.

**Server: the token guard.** The handler should read the progress token from `extra._meta?.progressToken` and notify only if it is defined, here inside a loop over `steps` with index `i`:

```typescript
const token = extra._meta?.progressToken;
if (token !== undefined) {
  await extra.sendNotification({
    method: "notifications/progress",
    params: { progressToken: token, progress: i, total: steps.length, message: steps[i].name },
  });
}
```

**Widget: data access.** Flag any `fetch()` aimed at the team's own API. The iframe blocks cross-origin requests, so the request has to be routed through `app.callServerTool()`.

**Widget: supersession handling.** Older widget instances stay mounted in the chat, so each instance should be able to tell when a newer one has replaced it. Look for a value `seq = Date.now() + Math.random()` posted as `{ seq }` on a shared `BroadcastChannel`, and a listener that, on receiving a higher `seq`, sets `superseded = true` and adds the `superseded` class to the body (opacity .45, pointer-events none). Outbound messages should pass through a guard:

```js
function safeSend(msg) {
  if (!superseded) app.sendMessage(msg);
}
```